Margaux has just moved into a flat in Lyon, and the kitchen tap drips. She knows no one in the city who could recommend a plumber, but she already uses Claude for everyday questions and wonders whether it can help her find someone local.

The Claude marketplace lists a plugin called pagesjaunes, which is meant for this kind of need. A plugin is an add-on that gives Claude extra tools to work with, and the pagesjaunes listing describes its purpose in one line: "Find the right local professional in France". Its scope is French businesses, which fits Margaux's situation in Lyon.

To start using it, she opens the pagesjaunes listing in the Claude marketplace and selects the button labelled "Add to Claude", which opens in a new tab. That button is how users add the plugin.